**How to turn on the hard gate in pr-review-crew**

In the `pr-review-crew` quickstart from Anthropic's claude-quickstarts repository, `review-crew / people` is the required check that counts human approvals of a pull request. The hard gate, `gate.yml`, hands that check from the GitHub Actions app to a GitHub App of your own.

1. Copy `ci/gate.yml` into `.github/workflows/`.
2. Make a GitHub App with two permissions, checks write and pull requests read, and install it.
3. Create an environment called `crew-gate` and allow only the default branch to use it.
4. In that environment, store the App's id as the secret `CREW_APP_ID` and its key as the secret `CREW_APP_KEY`.
5. Put the App's slug in the variable `CREW_APP_SLUG`.
6. Set the gate option under `[review]`:

```toml
[review]
gate = "app"
```

7. Pin the required check `review-crew / people` to your App.
8. Leave the requirement that branches be up to date in place. Your App counts from the same list of changed files that GitHub supplies, so the rule still matters.

After setup, the gate runs from the default branch at the start of each review run, while the check waits, and again once the run has ended. It verifies the run's file, pull request, branch and head (the commit under review). The critical areas, which require two approvals when a change touches them, are worked out afresh from the default branch and GitHub's own changed-file list. A changed base is treated as doubt, and the gate never reduces a count that the App set earlier.